**Worked examples: where the unused Claude Pro value goes after an upgrade to Max**

Moving from Claude Pro to Claude Max usually leaves some paid Pro time unused. Three subscribers show the different ways that value is handled.

**Priya, partway through her Pro billing period.** Priya did not subscribe through Google Play. On the day she upgrades, her billing cycle restarts. Her charge is the price of a full Max billing cycle with a prorated credit subtracted for the Pro time she had left. She also happened to be at her Pro usage limit; since usage starts fresh on the Max limits right away, she resumes using Claude without waiting for a session reset.

**Tomás, on an annual Pro plan.** Much of Tomás's year is still ahead of him, and the remaining balance on his annual Pro plan is greater than the price of the Max plan he picks. Under that condition he receives a credit to his account for the remaining balance, and the credit is applied to future subscription costs.

**Lena, subscribed through Google Play.** Lena is charged the full price of Max when she upgrades, with nothing deducted. The unused value of her Pro plan is converted into extra days on Max, so her renewal date falls a few days later than a full month out. She keeps the value of her remaining time, only in the form of days.

The outcome, then, is a lower charge, an account credit or a later renewal date, depending on the Pro plan held and where it was bought.